**Picking models from a readable list**

Anja configures Claude Desktop for a company in Germany that reaches Claude through Amazon Bedrock. She keeps a cheat sheet to tell the Claude models apart while building the model list.

Claude Desktop v20.12914.0 (2026-12-31) added Claude models by name to the model list in Setup for third-party (3P) deployments. It also added them in the Enterprise Admin Console for Amazon Bedrock outside the US, which covers Anja if her company uses the console.

She should read the labels before choosing: models marked (global) let AWS process requests in any region.

Names don't show in three cases: Bedrock Mantle, AWS GovCloud, and Vertex AI in a single region. An administrator on one of those won't see names in the list.